**Keeping the grading criteria with the skill**

Once the pass criteria for a skill's output are final, they can live alongside the skill itself. The user asks Claude to append them to the end of the skill under the heading "How to check the result" and then to show the skill's instructions. In Claude Academy's AI Fluency for Scientists (beta) course, this is the last step of the exercise on writing an eval for a skill.